Sandbox per session is a deployment pattern for self-hosted Claude Managed Agents workers (beta) in which a poller launches a fresh sandbox for every session it claims. It gives stronger isolation than the in-process pattern, where tool calls share one working directory. Choose it for a fresh filesystem, resource limits, or per-session network controls. A Helm chart exists for Kubernetes.